**Can I request twenty scopes on one workload authorization grant credential? Also, is "Acme Prod" fine as the tenant value?**

Neither fits the limits. On a `wag` credential in Claude Managed Agents (beta), `scope` is a space-separated list of OAuth scope values capped at 16 values and 512 characters, and it can't include scopes that Anthropic reserves. Twenty values is over the cap.

The `aud_tenant` field identifies your account on the authorization server. It accepts up to 256 characters of printable ASCII with no spaces, so "Acme Prod" is invalid, while an identifier such as `acme-prod` has the right format. Both fields are optional, and neither can be edited after the credential is created.